A game studio's tools programmer has installed Anthropic's TypeScript package for reaching Claude through Microsoft Azure. She now has a blank file open and keeps guessing at what the package exports and whether braces belong in the import.

In the Anthropic SDK for Microsoft Foundry (`@anthropic-ai/foundry-sdk`), the client class is called `AnthropicFoundry`, and it is brought in as a named import, inside braces. An instance of this class is the object that sends requests to the Claude API via Microsoft Azure AI Foundry.

```ts
import { AnthropicFoundry } from '@anthropic-ai/foundry-sdk';

const client = new AnthropicFoundry({
  apiKey: process.env.ANTHROPIC_FOUNDRY_API_KEY,
  resource: 'example-resource',
});
```

She replaces `example-resource` with the name of the studio's Foundry resource, then calls `client.messages.create` to talk to Claude.